**Q: Hi! A few colleagues are trying to sign in to the Claude add-in in Word with their Claude accounts. One gets told the browser couldn't be verified, and another sees an approval page that never finishes loading. What's going on?**

Both symptoms match blocked domains. In Claude for M365 deployments that use Claude accounts and the Anthropic API (1P), the `claude.ai` sign-in and approval pages open in the user's web browser and depend on extra hosts. The hCaptcha browser check needs `hcaptcha.com` and `*.hcaptcha.com`; if those are blocked, approval can fail with the "couldn't be verified" message. Scripts and stylesheets come from `assets-proxy.anthropic.com`; if that is blocked, the approval page can't finish loading and the sign-in can't be approved. Ask IT to allow all three entries.